Verified business facts can be reconciled across the owned pages that AI systems use, and a Claude marketplace skill is described as doing this. It starts from an approved business identity and also takes URLs, policies, product facts and snapshots of pages. The listing for the SEO Toolkit & AI Visibility - Automations.app plugin identifies the skill as ai-entity-fact-reconciliation.